One `anthropic_access` entry has appeared in the audit feed of a fitness-coaching chatbot built on the Claude Messages API. The on-call developer knows that it records an Anthropic employee viewing content, and he wonders what could have prompted the view and whether other views might have gone unlogged.

The entry comes from Access Transparency, which is available to eligible customers and writes to the Compliance API Activity Feed. Its design addresses both questions. Anthropic personnel access customer content only for safety review or incident response, and human access happens only under a published reason code. For an explanation, he can consult Anthropic's published reason codes.

On completeness, Anthropic's internal tooling that can reach covered content is instrumented to emit an event on each view. That applies to covered content only; automated processing, such as safety classifiers, produces no `anthropic_access` events.